**The fallback branch of a browser call dispatcher**

Dispatch code that maps member names to browser actions needs a branch for names it has switched off or has no handler for. In that branch, tell Claude plainly that the capability is missing, and flag the result with `is_error: true`. For the browser use tool (`browser_toolset_20260801`), a call to `javascript_exec` in such an environment is answered like this:

```json
{
  "type": "tool_result",
  "tool_use_id": "toolu_...",
  "toolset_name": "browser",
  "is_error": true,
  "content": "Error: javascript_exec is not enabled in this environment."
}
```